A translation platform for technical manuals gets a refusal from claude-sonnet-5-5 in chapter four. The developer resends the request with only the model name swapped and ignores the token that came back.

The request enables Resumable Messages, a Claude API beta (header `resumption-2026-10-08`), and `stop_details.resumption.type` is `available_on_other_model`. A correct retry goes out within 5 minutes and makes these changes:

1. It sets `resumption.token` to the token from `stop_details.resumption`.
2. It sets `model` to a model that a fallback credit retry allows.
3. It leaves `fallbacks` out.

The token carries the same credit as a fallback credit token, whereas starting again on another model without a token gets no fallback credit. The developer also chooses what `messages` holds: all the turn's complete blocks for a takeover, or none of them for a fresh start.